Mei subscribes her warehouse agent to a live feed of door-sensor readings. After a network outage she expects the missed readings to arrive, but none do, and she notices that the server gave her `cursor: null` instead of a position to resume from.

Nothing is broken. In MCP Events, the Beta extension to the Model Context Protocol identified as `io.modelcontextprotocol/events`, replay is optional and is decided per event type. A cursor is the server-defined position that lets a client resume a stream. When an event type has no addressable history, the server returns `cursor: null` for it.

For such a type, Mei's client always starts from now, and whatever happened during the gap cannot be recovered through the subscription. Another event type on the same server may still support replay, so she checks the cursor for each type separately.